**Q: Which folder am I supposed to hand to `--plugin-dir` in Claude Code, and how do I confirm the plugin loaded?**

Pass the plugin's root directory. That's the one containing `.claude-plugin/plugin.json` and the component directories such as `skills/`. For a plugin that lives inside a marketplace folder, point at the plugin itself:

```shell
claude --plugin-dir ./my-marketplace/plugins/my-plugin
```

To confirm the load, type `/plugin` in the session and open the **Installed** tab, where the plugin's details pane lists its components. Check there even when nothing looks wrong. Pointing the flag at a marketplace root shows no error, and the plugins under `plugins/` don't load.